**Q: My MCP server needs to control a desktop program and read files on the user's disk. I'm assuming MCPB is the recommended route. Correct?**

Correct. MCPB is a local MCP server packaged with its runtime, and the decision matrix in Anthropic's build-mcp-server skill recommends it for both of your needs. For driving a local desktop app, the matrix pairs MCPB with one tool per action. For reading or writing the local filesystem, it also recommends MCPB but leaves the tool pattern open, saying it depends on the size of the action surface. Elsewhere the skill suggests one tool per action for under about 15 actions and search + execute for dozens to hundreds.